**`agent_toolset_20260401` supplies cloud tools; a worker supplies self-hosted ones**

`agent_toolset_20260401` is the route by which a `cloud` environment in Claude Managed Agents (beta) provides its built-in tools. A `self_hosted` environment gets them from the worker, the process on your infrastructure that claims work and executes tool calls. That worker can supply them in any of three forms:

- the default set of the SDK's `EnvironmentWorker`
- `beta_agent_toolset(env)`
- the fixed set of the `ant` CLI